A kiosk concierge for a hotel lobby runs long sessions on Claude Managed Agents. Its developer keeps every piece of partial text in memory, worried that a late fragment could overwrite a finished reply or that the same reply could be announced twice.

Event deltas (beta), the live previews of agent text, come with a guarantee that covers both worries. A stream connection emits at most one `event_start` for each `event_id`. The buffered event, such as `agent.message`, is the last thing that connection delivers for that `id`.

So the kiosk can create preview state on `event_start` without checking for a repeat on that connection. Once the buffered event arrives, it can free the entry for that ID, as no `event_delta` will follow. The guarantee is stated per connection, so the kiosk keeps its preview map tied to the connection that filled it.